**Plugins in Claude Desktop: connecting to Box as a user**

**Plugins** is where a Claude Desktop user on third-party inference connects to Box after an admin has added Box's MCP server for the organization. The Box entry appears under **From your organization**. The user clicks **Add** next to it, then signs in to Box in the browser. Each user completes this step individually, as the last part of the Box setup.